Auto-update in Claude Code is a per-marketplace setting on the user's side that fetches new plugin versions in the background. For an author's own plugin marketplace it is off by default. Once turned on, it does what `claude plugin update` does: it refreshes the marketplace and installs the new copy when the plugin's version has changed. It runs on a delay after the session starts.